A single chat, Claude Code session, or Cowork task could not carry a tag such as a cost code before December 11, 2026, because tagging in Claude was limited to projects. Anthropic's announcement put it this way: "Until now, only projects could take tags." The change that lifted this limit is the Claude Enterprise beta of tags on chats and sessions.